Keeping one matter's files apart from another's is a standing instruction in Anthropic's litigation-legal plugin: Claude must not read a different matter's files unless the `Cross-matter context` setting is `on`. If matter workspaces are enabled and none is active, Claude is to ask which matter applies, and the user answers by running `/litigation-legal:matter-workspace switch <slug>` or saying `practice-level`. For in-house users the workspaces are off by default, so practice-level context is used. These rules appear in the `/claim-chart` skill.